Claude Code in the terminal doesn't use the OS identity broker, the operating system's Microsoft Entra sign-in component that Claude Desktop on 3P can use. An administrator who manages terminal Claude Code from the Enterprise Admin Console, with a connection whose sign-in flow is `broker`, can allow it to sign in with the browser instead. In that case, Claude Code can store a refresh token on the computer.